**`status` and `is_error` on a Claude `tool_result` block**

`status` and `is_error` are mutually exclusive on a `tool_result` block in the Claude Messages API. `status` is the async-tools field that marks a call as, for example, `"running"` or `"failed"`. Some SDK helpers set `is_error` automatically. When a block needs `status`, skip such a helper and write the block directly, as in this Python dictionary:

```python
{"type": "tool_result", "tool_use_id": tool_use_id, "content": "Missing input: package", "status": "failed"}
```